**Budget raised, run still paused**

Two things can pause a workflow run (one execution of an agent-written, multi-agent program) in Claude Managed Agents (beta): the session's budget and an interrupt. Raising or removing the budget brings back the runs that the budget paused, but it leaves out any run that the interrupt also paused. Getting everything moving again therefore takes up to two steps. If the session is `idle` with `budget_reached`, change the budget first. Then tell the agent to continue its runs, which might be waiting for that instruction, by sending a `user.message`.